A ceramicist comes home from a studio shoot with a folder of new pictures and short clips of her mugs, bowls and planters. Her Etsy shop has dozens of listings, and she does not want to open each one and attach files by hand.

Bulk Photo & Video Upload for Etsy is a plugin listed in the Claude marketplace at claude.com/marketplace/plugins, and it covers this job. It uploads photos and videos from a folder to many Etsy listings. The same plugin can also set a listing's main photo and write alt text, which is a written description of an image. Its marketplace page has an "Add to Claude" button. With the plugin added, the ceramicist can use it for the uploads, the choice of main photo and the image descriptions.